**Q: Do I have to rotate or regenerate API keys after turning on 30-day retention for my Workspace? I want to call Claude Fable 5.1.**

No new keys are needed. After data retention is on for a Workspace in the Claude Console, requests to Covered Models from that Workspace's existing API keys succeed. Covered Models are those, such as Claude Fable 5.1, that require 30-day retention.

There's one condition: your organization must already have access to the model. Also confirm that the key belongs to the Workspace where retention is on, because in a zero data retention organization the setting is per Workspace. The change applies to new requests right away, and in rare cases it can take up to an hour.